The Google Cloud (Anthropic managed) URL for Update Session, the beta Managed Agents operation, has two parts divided by `/invoke`. Before it come the project, the location `global` and the workspace ID; after it comes the API path `/v1/sessions/$SESSION_ID`.

```
/v1/projects/$ANTHROPIC_GOOGLE_CLOUD_PROJECT/locations/global/workspaces/$ANTHROPIC_GOOGLE_CLOUD_WORKSPACE_ID/invoke/v1/sessions/$SESSION_ID
```

The curl call to this path on `claude.googleapis.com` sends no `anthropic-workspace-id` header, whereas the call on Claude Platform on AWS does.